An on-call engineer named Kwame has signaled a runner to restart, but it was configured to linger for 45 minutes and he needs the host back sooner. He is tempted to kill the process outright.

The runner belongs to a Claude Code self-hosted environment (public beta, Team and Enterprise plans) and uses `--defer-shutdown-max-min 45`, which requires Claude Code v2.1.238 or later. Kwame may not need to act: at any stage of a deferred shutdown, the runner exits 0 as soon as no sessions remain on it.

To hurry it cleanly, he sends a second signal during the first two stages, meaning the 45 minutes or the post-release grace that follows them. That starts the drain immediately, and the drain stops the sessions and runs the `post-session` hook. He then sends nothing more, because once a drain is under way the next signal force-exits the runner.